Sending Claude a prompt and getting a generated response back is a standard API call, and calls of that kind can fall under zero data retention (ZDR). The model in the request still matters, because Covered Models are subject to restrictions. The ZDR-eligible feature that handles these standard calls is the Messages API, which gives direct prompting access to Claude.